**Can I just get all my campaigns ranked best to worst from the commerce-agents merchant agent? Also, one of my sends is missing from the review.**

A single ranking across acquisition and retention campaigns is not what the marketing-campaigns skill in anthropics/commerce-agents asks for. Claude is told to report the two kinds side by side, each with the measurable it is judged on, and not to rank them on one number. The review's figures are shown with the `present_metrics` tool.

As for the missing send, a review covers the campaigns that `get_campaign_performance` returned. A send which that tool did not include is reported as not visible to this flow.